**Finding out why Anthropic refuses the heartbeats**

Samir operates the self-hosted Agent Proxy for a fintech team's Claude Code runners. Its `/readyz` endpoint answers 503, and the log shows heartbeats refused with status 401 or 403. `/readyz` answers 200 once Anthropic has accepted a heartbeat from the proxy, so the refusals explain the 503. He is tempted to guess at the cause and rotate the key.

The `doctor` command finds the cause for him. On the proxy's machine, as the proxy's account and by the full path of its `claude`, he runs:

```bash
claude self-hosted-agent-proxy doctor
```

In Kubernetes, he runs it inside the proxy's container. The line to read is `API:`. A failing line carries a message, and he applies the fix for that message. A passing line means that he should contact his Anthropic account team.